# How to Plan for a Claude Mythos Model

Claude Mythos 5.2, Claude Mythos 5.1 and Claude Mythos 5 are listed with limited availability, so planning covers access as well as price.

**1. Confirm the access route.** Limited access means that only organizations verified through one of Anthropic's verification programs can use the model. The Cyber Verification Program is one such program.

**2. Apply.** Submit an application to the program that covers your use case. That application is how access is requested.

**3. Look up the rates for the exact version.** Each Mythos model is priced like the Claude Fable model with the same version number. Amounts are in USD per MTok (million tokens):

| Models | Base input | 5-minute cache write | 1-hour cache write | Cache hit or refresh | Output |
| :-- | :-- | :-- | :-- | :-- | :-- |
| Mythos 5.2, Fable 5.2 | $8 | $10 | $16 | $0.20 | $40 |
| Mythos 5.1, Fable 5.1 | $10 | $12.50 | $20 | $0.25 | $50 |
| Mythos 5, Fable 5 | $10 | $12.50 | $20 | $1 | $50 |

A cache write stores a prompt prefix in the prompt cache, and a hit reads the prefix back while refreshing it.

**4. Price a sample month.** Suppose a workload uses 10 MTok of base input, 100 MTok of cache hits and 2 MTok of output, leaving cache writes aside. Mythos 5.2 comes to $80 + $20 + $80 = $180. Mythos 5.1 comes to $100 + $25 + $100 = $225. Mythos 5 comes to $100 + $100 + $100 = $300, and the whole $75 gap between it and 5.1 is due to cache reads.